**Q: I've set up a few Claude plugins before. I assume the Quo one is read-only, just pulling transcripts and messages?**

That assumption is mistaken. The plugin for Quo, a business phone system listed in the Claude marketplace, provides nine tools, and three of them are named for sending, creating, or updating: `send-message`, `create-contact`, and `update-contact`. The other six are named for fetching, listing, or getting data. The full set on the listing is:

- `send-message`
- `create-contact`
- `update-contact`
- `fetch-call-transcripts`
- `fetch-messages`
- `list-users`
- `list-inboxes`
- `list-contacts`
- `get-contact`

Transcripts and messages account for two of the fetch tools, while four of the nine tools deal with contacts.